**I set `CLAUDE_CODE_DISABLE_FEATURE_FLAGS=1` on our Claude Code self-hosted runner. Telemetry is off now, correct?**

No, telemetry is still on. That variable is related to the telemetry controls but does a different job: it stops Claude Code from fetching feature flags. Session children in your self-hosted environment (public beta on Team and Enterprise plans) keep sending operational telemetry to Anthropic unless `DISABLE_TELEMETRY` is also set on the runner process.

If you want both effects, set both variables on the runner. Check your version as well, because `CLAUDE_CODE_DISABLE_FEATURE_FLAGS` needs Claude Code v2.1.319 or later.